**Q: While streaming in TypeScript, I'd like to show users roughly how many tokens of thinking have been produced. Is there anything for that?**

There is a beta for it. Version 0.98.0 of the Anthropic TypeScript SDK (2026-05-21) added support for the thinking-token-count beta, which gives estimated tokens in thinking block deltas when streaming. The numbers are estimates, so present them to your users as approximate.

For insight into caching rather than thinking, look at cache diagnostics. Version 0.96.0 (2026-05-13) added it as a beta, and version 0.129.0 (2026-09-28) later marked cache diagnostics as generally available (GA), with `diagnostics` on `Message` and `MessageCreateParams`.